A call missing from the published list of failures for `limited` cloud sandboxes is not thereby guaranteed to succeed, because the Claude Managed Agents beta list omits some calls that the API rejects. For the listed calls, the outcome depends on the kind of credential, and dropping the API key does not help. Other Claude credentials from another organization are rejected on all of them, and the cases that fail for API keys fail equally for Claude API access tokens.